Enterprise Frontier Safeguards (EFS, in beta) on Claude Platform on AWS involves three kinds of people. A cloud admin runs a setup file from the Claude Console that creates the Amazon S3 bucket and a key and gives Anthropic access. An Organization Admin works in the Claude Console to connect the bucket, turn on EFS for each workspace and attach any key. Your reviewers review Safety Cases afterward.